Escape-room designers watch Claude write puzzle clues on a shared screen through a non-blocking Java call. The line meant to store the finished clue set runs right after the request starts, long before the last clue appears.

Async streaming in the Anthropic Java SDK does not block the calling thread, so the code has to wait before reading the result. Use a `MessageAccumulator`, the helper that assembles a `Message` from stream events. On an async stream it sits inside the `subscribe()` lambda instead of a `peek()` step, and `.contentBlockDelta()` can follow `accumulate(event)` directly.

```java
MessageAccumulator messageAccumulator = MessageAccumulator.create();

client.async().messages()
    .createStreaming(createParams)
    .subscribe(event -> messageAccumulator.accumulate(event).contentBlockDelta().stream()
        .flatMap(deltaEvent -> deltaEvent.delta().text().stream())
        .forEach(textDelta -> IO.print(textDelta.text())))
    .onCompleteFuture()
    .join();

Message message = messageAccumulator.message();
```

`.onCompleteFuture().join()` waits until the stream is done, and `message()` is read only after it returns.